# Worked example: fixing one bug with Claude Code

A developer has a date-parsing bug in `src/billing/invoice.ts` and opens Claude Code, Anthropic's coding tool, to fix it.

**Supply the context first.** She skips a long, carefully engineered prompt. An @-reference (an `@` followed by a file or directory path) points Claude at the code, and she pastes the error from her log directly below it. In Claude Code, relevant context achieves more than elaborate prompting.

```text
@src/billing/invoice.ts fails on month-end dates. Log output:
RangeError: Invalid time value at parseDueDate
Only change parseDueDate.
```

**State the scope.** The last line of that prompt keeps the edit surgical. In Claude Code, Claude respects scope when the scope is stated, so a phrase of the form "only change X" limits the work to X. Asking for a diff is the other way to keep an edit narrow.

**Review the plan.** She presses **Shift+Tab** to enter plan mode. In this mode Claude describes the changes it intends to make and puts them forward for approval before executing them, so she reads the plan before any edit is made.

**Handle the miss.** After she approves, one test still fails. Rewording the original request is the weaker move here. She pastes the failing test back and asks Claude to address that specific failure:

```text
This test still fails. Fix this failure:
FAIL parseDueDate handles 29 February
expected 2024-02-29, received 2024-03-01
```

A stack trace serves the same purpose when the problem is a crash instead of a failed test.